`claude://` is the URL scheme that the Claude mobile apps for iOS and Android respond to. A third-party app, a shortcut or a web page can use a `claude://` link to do one of three things in the Claude app: open the Code tab, jump to an existing Claude Code session, or prefill the composer where a new session is started. The account must have Claude Code access. Without that access, the links won't work.